A Python developer working on a library-catalog search assistant wrote a helper that fetches a Google access token and glues together a long address for every request:

```text
https://claude.googleapis.com/v1/projects/{project}/locations/global/workspaces/{workspace}/invoke
```

He would rather not maintain that helper. For Claude Models on Google Cloud (Anthropic managed), the Anthropic-run Claude API reached through a Google Cloud project, the SDK client does both jobs. In Python it is `AnthropicGoogleCloud`. It resolves his Google credentials, and it assembles the base URL out of his project, location, and workspace ID. The client is in beta.

He installs it and supplies the two IDs through environment variables:

```bash
pip install -U "anthropic[google_cloud]"
export ANTHROPIC_GOOGLE_CLOUD_PROJECT="my-project-id"
export ANTHROPIC_GOOGLE_CLOUD_WORKSPACE_ID="wrkspc_01AbCdEf23GhIj"
```

His calling identity still needs `roles/claude.user` on the project and Application Default Credentials.